**Install on GitHub and Select repositories**

**Install on GitHub** and **Select repositories** are examples of buttons that a repository access error can offer in a Claude Code project (public beta on Pro, Max, Ultra, Team, and Enterprise plans). Clicking the button the message shows is the way to fix GitHub access. Some messages have no button; in that case, go through the GitHub access setup. Once access works, ask Claude in the project conversation to start a new thread, meaning a new session, for the same work.